**Customer-managed keys on Claude Models on Google Cloud (Anthropic managed)**

*Q: We're on Claude Models on Google Cloud (Anthropic managed). I figured I need Organization Admin and a storage bucket to use our own encryption key. True?*

Neither is required there. To set up a customer-managed key (CMEK) on Claude Models on Google Cloud (Anthropic managed), the role you need is `roles/claude.admin`, which takes the place of Organization Admin. A bucket isn't a prerequisite, so you can use a key without one. The entry point is also specific to this platform: you open the Claude Console from the Google Cloud console, and then follow the steps for your own key when adding cloud resources.